**Someone told me only the newest Fable release can drive a browser, and we're on claude-fable-5. Do we have to upgrade?**

You don't. `claude-fable-5` supports Claude's browser use tool, and so do `claude-fable-5-1` and `claude-fable-5-2`. The Mythos family has the same three versions covered: `claude-mythos-5`, `claude-mythos-5-1`, and `claude-mythos-5-2`. That makes six supported models across the two families.

To use the tool with your current model in the Python SDK, add the toolset entry to a Messages API request:

```python
client = anthropic.Anthropic()

response = client.messages.create(
    model="claude-fable-5",
    max_tokens=2048,
    tools=[{"type": "browser_toolset_20260801"}],
    messages=[
        {"role": "user", "content": "Open example.com/docs and find the pricing link."}
    ],
)
```

Your application supplies the browser and runs the calls that come back.